A platform team at an online retailer wants its pipeline to create Claude workspaces automatically. They intend to grant the pipeline its admin rights through a rule written in Terraform, like their other rules.

That particular rule has to be made elsewhere. In Workload Identity Federation, a federation rule's `oauth_scope` limits what the resulting access token can do. Through the Claude API, the value can only be `workspace:developer` or `workspace:inference`. An `anthropic_federation_rule` in the Anthropic Terraform provider can therefore contain a line like this:

```hcl
oauth_scope = "workspace:developer"
```

A rule with any other scope, `org:admin` included, is managed in the Claude Console. Workspaces are organization resources, so the team creates an `org:admin` rule in the Console. It must target a service account whose `organization_role` is `admin`, because the default role, `developer`, isn't enough to manage organization resources.